Building and managing account and contact lists inside a Claude conversation is a capability described on one Claude marketplace listing, and two parallel sets of tools there are named for lists. Contact lists have `ListContactLists`, `GetContactList`, `CreateContactList` and `AddContactsToList`. Organization lists have `ListOrganizationLists`, `GetOrganizationList`, `CreateOrganizationList` and `AddOrganizationsToList`. Each set uses the same four verbs, List, Get, Create and Add, and both sets are part of the Sumble plugin.